# Choosing Claude Haiku 5.5 for high-volume work

Claude Haiku 5.5 is a model on the Claude API designed for workloads that run at high volume and are sensitive to latency. Typical jobs are classifying text, routing requests, extracting fields from documents, and acting as a subagent that handles one piece of a larger task.

Its context window, the amount of text it can work with in one request, is 1M tokens, and it can return up to 128k output tokens. Claude Haiku 4.5 offered 200k tokens of context and 64k of output. The extra room has a cost: long prompts on Claude Haiku 5.5 are billed at higher long context prices.

The model supports adaptive thinking, which means that Claude Haiku 5.5 itself decides whether a request calls for thinking and how much thinking to do. This is on by default, so a request gets it without asking. A developer who wants faster or cheaper responses has two controls. The preferred one is the optional `effort` parameter, which trades response quality against speed and cost. The other is to switch thinking off, which is allowed only at `high` effort or below:

```json
{
  "thinking": {"type": "disabled"}
}
```

Prompt caching also reaches shorter prompts than before. Claude Haiku 5.5 caches prompts from 512 tokens upward, whereas Claude Haiku 4.5 required 4,096. A 1,500-token set of routing instructions that sets `cache_control` falls between those two minimums, so Claude Haiku 5.5 caches it.